Some applications built on Claude have users who return to one document many times, keep a conversation going over several turns, or refine a prompt through quick iterations. When these requests come close together in time and repeat the same content exactly, Claude can reuse its earlier processing, which makes responses faster and cheaper. Prompt caching is the feature that fits such applications especially well.